**A colleague insists we have to leave bedrock-runtime for a different AWS offering before Claude can use persistent memory files. True?**

No migration is needed for that. The Claude memory tool, which lets Claude write files under `/memories` and read them back in later conversations, is available on Amazon Bedrock (bedrock-runtime). It is equally available on the other Bedrock variant, called simply Amazon Bedrock, and on Claude Platform on AWS. All three AWS routes offer the tool through the Messages API for all models. What you do need, whichever route you use, is a handler in your application that runs each memory operation Claude requests and returns the result in a `tool_result` block.